**I assumed stdout from Claude's code execution tool would trickle in as deltas when streaming, like text does. My handler never sees any. Where's the output?**

Results aren't sent as deltas. With `"stream": true` on the Claude Messages API, the code execution tool's input streams piece by piece, but each result block arrives whole in one `content_block_start` event, after a pause while the command runs:

```sse
event: content_block_start
data: {"type": "content_block_start", "index": 2, "content_block": {"type": "bash_code_execution_tool_result", "tool_use_id": "srvtoolu_xyz789", "content": {"type": "bash_code_execution_result", "stdout": "   A  B  C\n0  1  2  3\n1  4  5  6", "stderr": "", "return_code": 0, "content": []}}}
```

Read `stdout`, `stderr`, `return_code` and `content` straight from that start event. A handler that only inspects `content_block_delta` events will miss the output. The `tool_use_id` matches the `id` of the earlier `server_tool_use` block.